**Changing scopes on a Linked billing connection (Claude Platform, beta)**

A change of scopes happens when a linked customer approves scopes other than those on their current connection, for example `offline_access` added to `billing:attribution`. The code exchange then ends the earlier connection between your user profile and the customer's Claude organization, along with its OAuth tokens. It creates a new connection that has a new ID. Store both the new connection ID and the new OAuth tokens.